# Troubleshooting: the Claude API refuses a request billed to a linked customer

**Applies to:** Linked billing (beta, Claude API), the Claude Platform OAuth feature that lets a customer pay through their own Claude organization for usage in your product.

**Symptom.** A request that you marked for the customer to pay is refused.

**Why it happens.** When Anthropic is unable to bill the customer, the Claude API rejects the request. It never moves the charge to your organization on its own.

**Usual causes**

- *A spending ceiling was hit.* The customer's approver, who holds the Admin or Billing role in their organization, can set a monthly spend cap for your app, and the customer may have reached it. Their organization may also have reached its monthly spend limit.
- *No usable credit.* None of the credit on the customer's account can pay for the request.
- *The connection is over.* The connection is the tie between the customer's organization and the user profile, your record for that customer. It usually ends because the customer unlinked your app, an Admin of your organization unlinked the customer in the Claude Console, or your back end ended it through the API. Anthropic sends you no notice when a customer unlinks, so check whether the customer is still linked.

**Serving the request anyway.** You can resend it as a request that you pay for, by setting `bill_to` to `self` in `billing_policy` or by omitting `billing_policy`. This option is unavailable if Anthropic has limited your organization to billing customers, since in that case you cannot pay for requests yourself.